Every Monday, an analyst at a regional bus operator counts rows in ridership exports, hunts through scripts for a column name, and archives the folder by hand. She wants to ask for these chores in plain English.

File operations like these fit the bash tool on the Claude API (`bash_20250124`). It is a client tool: Claude requests a shell command, and her application runs it and returns the output as a `tool_result`. Her three chores match three common patterns:

```bash
wc -l *.csv && ls -lh *.csv                  # process data
find . -name "*.py" | xargs grep "pattern"   # search files
tar -czf backup.tar.gz ./data                # create a backup
```

One bash process stays alive across calls, so the archive created by one command is still there for the next. Her application should treat each command as untrusted input and validate it against an allowlist before running it.